# Timeline: A Nightly Report Job Loses Its Stream (Managed Agents, C#)

A scheduled C# program asks an agent in Claude Managed Agents (beta) to write a sales summary to `/mnt/session/outputs/`. It follows progress on the session's event stream, and `events` stands for `client.Beta.Sessions.Events`.

**02:00** The program opens the stream and sends its `user.message`.

**02:06** The stream stalls, and the read throws `TaskCanceledException`. A stream can close or throw while the turn is still going, so the program draws no conclusion about the agent's work. It leaves the original message alone, sends no second copy, and starts to reconnect.

**02:07** Three calls follow in a fixed order: the new stream, the status, the history.

```csharp
using var stream = await events.WithRawResponse.StreamStreaming(session.ID);
var status = (await client.Beta.Sessions.Retrieve(session.ID)).Status;
var history = (await events.List(session.ID)).Paginate();
```

History items carry the same `.Value` types as stream events.

**02:07** The session isn't `terminated`. The newest status event in the history is an idle whose stop reason is something other than `requires_action`, and neither a `user.message` nor a `user.define_outcome` comes after it. The turn is therefore over, and the program stops here. Had it read the new stream, no event would have arrived to end its loop. A `terminated` session would have led to the same stop.

**02:08** The program lists the session's files:

```csharp
var files = await client.Beta.Files.List(new() { ScopeID = session.ID, Betas = ["managed-agents-2026-04-01"] });
```

`ScopeID` limits the result to this session and needs the `Betas` value beside it. The summary is in the list. On a night when the program lists immediately after the idle event, the file might be missing, because outputs can take a few seconds to be listed. The job's code repeats the listing in that case.